A user of the Claude for Manufacturing plugin who wants the overnight production report can ask for it in ordinary words. Saying "do the overnight report," "update the operations dashboard," "run the morning pulse" or "morning plant pulse" is meant to select the same skill, and so is scheduling the daily production run. All of these requests lead to `morning-plant-pulse`.